The Inference hooks inspection permission decides whose requests reach an organization's Inference hooks endpoint while the setting recorded as `rbac_inclusion_enabled` is on. That field belongs to the `inference_hooks_config_updated` activity in the Claude Compliance API. Only a custom role to which the permission was added grants it. Setting a role's "Capability access" to "All capabilities" or "All generally available" does not grant it. Members on a built-in role such as User, Admin or Owner never have the permission, so with the setting on, their requests are not sent to the endpoint.